**Five mistaken assumptions about tools in Claude Managed Agents**

Each claim below sounds plausible to developers using the Claude Managed Agents beta, and each is wrong. A custom tool here is one your code executes at the agent's request; `configs` is the per-tool settings array of the built-in `agent_toolset_20260401` toolset.

**"An old `ant__` tool name breaks every session."** It doesn't touch sessions that already exist. The 400 error falls on new sessions, when such a tool is on the session's agent after any overrides (or on an agent in the `predefined_agents` list of `subagents` or `workflows`).

**"We can keep updating that agent and rename the tool later."** An agent holding an `ant__`-prefixed custom tool accepts an update only when the update sends `tools` (`Tools` in C# and Go) without that name. The rename or removal has to be part of the next update.

**"A short description is enough if the schema is precise."** The description outweighs every other factor in tool performance by a wide margin. More context leads to better decisions about when and how a tool gets used, so plan on three to four sentences, or more for a complex tool.

**"Every `configs` entry needs `type`."** `{ "name": "bash", "enabled": true }` is complete, since the server infers `type` from `name`. When entries contain only `name`, `enabled` and `permission_policy`, adding `type` is allowed and not required. Responses carry it every time. C# and Go capitalize the fields as `Type` and `Name`.

**"Custom tools can't be served from the sandbox."** They can when the sandbox is self-hosted: the environment worker is able to serve them there, including tools that wrap an MCP server within your network.